Construction estimators upload blueprints to a bidding tool, which routes each job to a different Claude model over the Claude API. A general contractor wants to decide who keeps the safety data from its usage, and the developer worries that some routes will have to be dropped.

Offering Enterprise Frontier Safeguards (EFS) to customers handles that choice: the data sits in a bucket held by the tool's maker or by an eligible customer. On the Claude API, EFS for customer traffic is in beta on the Messages API for these models:

- Claude Fable 5.2, 5.1 and 5
- Claude Opus 5.6, 5.5, 5, 4.8, 4.7, 4.6 and 4.5
- Claude Sonnet 5.6, 5.5, 5 and 4.6
- Claude Haiku 5.5 and 4.5

The developer checks each route against that list. The company also needs Anthropic's approval to offer EFS, which it requests through its Anthropic account team.